Some Claude API features and model capabilities can be used while they are still experimental, ahead of joining the standard API. On-demand compaction is one such case: the application chooses when Claude summarizes a conversation, using the `compaction` parameter, and the feature is in beta. The mechanism that opens this early access is the beta header, and for on-demand compaction its value is `compact-2026-09-04`.